**Any cap on concurrent dynamic workflow runs in Managed Agents?**

Yes. In Claude Managed Agents (beta), the limit on open dynamic workflow runs is 10 by default. A run is a job that the session's agent starts to handle work with many pieces across several threads. If the agent tries to start another one while at the limit, the server refuses the start and creates no run.

Your client sees the refusal as a `workflow_run.error` event. Its `error.type` is `max_workflow_runs_error`, and its `workflow_run_id` is `null`. Like the other workflow run events, it appears on the primary thread's stream and in the session's event list, and it has no webhook, so watch the stream or list the events to catch it.